**I've started handing a lot of work to Cowork on my Ultra plan and got curious. Are those conversations used to make Claude better, and where do I control that?**

It depends on one setting. On Pro, Max, and Ultra plans, whether your Cowork conversations are used to improve Claude follows **Help improve our AI models**. You'll find it in **Settings > Privacy**, which you can open directly at https://claude.ai/settings/data-privacy-controls. Since Ultra is one of those three plans, check how **Help improve our AI models** is set on your account, and change it there if it doesn't match what you want.